Most of a sales operations analyst's week goes to shuttling information around. She pulls numbers from one tool, checks them against a spreadsheet, looks up background on a few accounts, and assembles everything into a briefing document. No single step is hard, but each briefing takes many of them, and she wants to hand off the whole chain.

Claude Cowork is meant for this kind of person and this kind of work. It suits knowledge workers whose day is spent moving information between files, apps, and tools, and it is for delegating multi-step work to Claude, such as research, documents, and browser tasks. The analyst describes the briefing as one task. Claude plans and executes the steps, working directly with her files, folders, and apps, while she steers and then reviews the finished document.